Product Management is a plugin listed in the Claude marketplace on claude.com, at claude.com/marketplace/plugins/product-management. According to its listing, it covers the full product management (PM) workflow. That workflow is given as six activities: writing feature specs, managing roadmaps, communicating with stakeholders, synthesizing user research, analyzing competitors, and tracking product metrics. The listing page offers an "Add to Claude" button.